**Writing the PR description after a hillclimb**

*My draft says, "All the failures I reviewed now pass." Is that a fair summary of what we achieved with our Claude app?*

That sentence describes the process, not the result. In eval hill-climbing (`/claude-api hillclimb`), which iteratively improves a Claude-powered app against a fixed eval, you read failing cases and edit the codebase in response. A better score on the cases you read while iterating does not count as the outcome.

The number that matters at the end is the test-set delta: how much the score on the test set changed compared with the starting point. Lead the PR description with that delta.